Self-service analytics with Claude, in which Cyera employees run their own data analysis, comes with challenges that Steve Klementowski, the company's VP of AI, named openly. One is a proliferation of dashboards. Another is that the interpretation of data can be off even with a great semantic layer, the well-defined set of tables Cyera built over its Snowflake data. He still valued results that point people in the right direction, calling them "a very hidden velocity gain for the company."